The estate-and-tax-brief skill in Anthropic's Claude for Financial Advisors plugin asks Claude to close with two to four directions to go deeper, and it treats the number two as a floor that applies to a run that reached some source. It is never a quota to be met by naming a direction that leads nowhere. When a brief was written around sources that never answered, the set of directions is shorter. When nothing can be explored further, Claude is told to offer the manual fallback, meaning the questions about missing data, and stop there.